Vendor payouts at a farmers' market collective were designed around one tool: the Claude agent calls it, the market coordinator sees the request, and money moves after she approves. The developer now wants to add Anthropic's full "Payments, account numbers, and financial records" block to the system prompt and keep everything else the same.

The two pieces conflict. The coordinator sees a request only when Claude calls that tool, and the block instructs Claude not to call it, because it says never to initiate, send or release a payment.

Either of two changes resolves this. The developer can add a second tool that only requests or queues the payment, leaving the block whole. Or the agent can be treated as one meant to pay: remove the sentences starting `Never initiate` and `Prepare the payment request`, and have the coordinator approve every payment call.